**Q: I'm new to Claude Code's auto-memory. If a memory file contains hidden characters or fake tags, do they go to Claude untouched?**

They do not, as of Claude Code 2.1.284. That release improved auto-memory loading, the step in which Claude Code passes saved memory content to Claude. Two kinds of content are neutralized before they reach Claude: invisible characters, and tags that imitate Claude Code's own markup. The handling applies both to `MEMORY.md` and to recalled memory notes. So if a line in `MEMORY.md` holds a tag made to look like Claude Code's markup, Claude Code 2.1.284 neutralizes that tag during loading.